**Paginated list results in MCP caching**

A paginated list result, under the caching model of the Model Context Protocol (MCP) specification version 2026-07-28, is cached page by page. Every page counts as an independently cacheable response rather than as a fragment of one large cached list. The design matches the way HTTP `Cache-Control` handles paginated resources. It also fits the MCP cache key, which combines the request method with the parameters that affect the result, such as the `cursor` on a paginated list request.